Ownership of the credential decides which organization's Claude Code settings Claude Desktop on 3P requests from Anthropic. When the third-party inference setup uses Anthropic's Claude API directly, with `inferenceProvider` set to `anthropic`, a Code session asks Anthropic for settings belonging to whichever organization owns the credential in use. These are the Claude Code server-managed settings, and an administrator should account for how they combine with the configuration deployed for Claude Desktop.